**Session diary: four rejected turns on one coding agent's message thread**

A developer kept notes while moving a coding agent on `claude-sonnet-5-5` to message threads, the Messages API beta (header `message-threads-2026-08-12`) in which the server keeps the conversation and each continue request sends only new messages plus `previous_message_id`.

**Turn 2.** The request builder still attached `tools` to the continue request. The API answered 400, and my handler crashed when it read `error.details.error_code`, because this error has none. A continue request that includes `system` or `tools` fails this way, since the thread keeps those values from the create request. I removed both and made the handler tolerate a missing code.

**Turn 5.** A refactor dropped `previous_message_id` from the `thread` object. The result was another 400 with no `error_code`, which the fixed handler logged without trouble.

**Turn 9.** A configuration reload changed one of the fixed fields, the ones that the API compares with the values stored for the thread. This time the 400 carried `thread_fingerprint_mismatch`, and the message named the field. I had two options: restore the original value, or start a new thread with the new one. I restored it.

**Turn 14.** The agent uses async tools, and it sent a `tool_result` block with `status: "running"` on a continue request. The API returned 404. This doesn't happen in every case, but a continue request with such a block, or with a later block for the same call, can get a 404 on a thread. For a 404 with the code `thread_not_found`, the fix is a replay: the full conversation, including the new messages, in a new request with `"thread": {"type": "create"}`, `system`, and `tools`.